The consolidated dataset of the claude-for-manufacturing plugin is one queryable working file produced by the `data-consolidate` skill. Its v1 format is an Excel workbook with one tab per entity. The writer is swappable, because the contract is the shape of the tabs and columns. Any record type that `data-consolidate` pulled must have a tab of its own. The contract explains the rule from experience: "A pulled input with no tab is how inventory went missing the first time this file was written."